A student building a study-group app for a hackathon is unsure when to enter the call, when to start listening for people arriving, and whether he has spelled the passcode field correctly.

The frontend example in Pattern 3 of "Retrieve Meeting Details and Subscribe to Events", from the partner-built Zoom plugin in anthropics/knowledge-work-plugins, nests the steps. `ZoomMtg.join()` from the Zoom Meeting SDK runs inside the `success` callback of `ZoomMtg.init()`. The in-meeting listeners are registered in the `success` callback of `join()`. The passcode parameter is `passWord`, with a capital W, even though the backend returns it as `password`:

```javascript
ZoomMtg.join({
  signature: credentials.signature,
  sdkKey: credentials.sdkKey,
  meetingNumber: credentials.meetingNumber,
  passWord: credentials.password,
  userName: userName,
  success: () => {
    subscribeToMeetingEvents();
  },
  error: (err) => {
    console.error('Join error:', err);
  }
});
```

`credentials` comes from the backend, and `subscribeToMeetingEvents()` registers the listeners.